**`claudeCodeProcessWrapperEnabled`**

`claudeCodeProcessWrapperEnabled` is a setting that Claude Desktop v4.23118.0 (2026-11-05) added for third-party deployments. It started Code sessions through the `processWrapper` launcher defined in Claude Code's managed settings, either on the device or on the SSH host. The launcher had to supply the inference credential. Sessions running on Windows, in WSL (Windows Subsystem for Linux) or in Cowork did not use it.